A greeting-card shop generates birthday verses, and its developer has long turned a randomness dial up so that no two cards sound alike. After she points the code at Claude Opus 5.5, every call comes back as a 400 error.

The dial is a sampling parameter. On Claude Opus 5.6, Claude Sonnet 5.6, Claude Opus 5.5, Claude Opus 5, Claude Fable 5, 5.1 and 5.2, Claude Opus 4.8 and Claude Opus 4.7, the Claude API rejects any request that includes `temperature`, `top_p` or `top_k`. Swapping one of the three for another fails the same way, and a 400 is not retryable. The fix is to delete the parameter:

```json
{
  "model": "claude-opus-5-5",
  "max_tokens": 300,
  "messages": [{"role": "user", "content": "Write a four-line birthday verse for a beekeeper."}]
}
```